The program lead at a youth literacy organization has filled his draft with phrases about deep commitment and long experience, and he wants to know what would score higher. The drafting reference of the grant-rfp-writer skill, part of Anthropic's Small Business plugin, says to be specific: "Numbers with sources beat adjectives, always."

It compares two sentences. "We have extensive experience serving at-risk youth" scores below "Since 2019 we have served 380 students annually across four school districts, with 71% advancing two grade levels in reading within twelve months." The second gives a start date, counts and a measured outcome. The program lead replaces his adjectives with his own organization's real figures. Those figures need a basis, because the same reference lists an outcome percentage nobody can source among its honesty failures.